A junior backend developer has just connected her team's reliability-testing tool and is unsure what to do first. She has never used it and cannot yet say what it offers.

The tool is Steadybit, and its plugin in the Claude marketplace includes a component named `get-started` for this moment. According to the plugin's listing, `get-started` is meant to get a user started with Steadybit right after they connect it. It also applies when a user asks to set up Steadybit, to try it, to get started with it, or asks what they can do with it. The developer qualifies already, since she has just connected, and a question such as "What can I do with Steadybit?" matches one of the listed cases too. The listing adds that the component finds out where the user stands.